**Five mistaken beliefs about operating Inference hooks**

Each belief below concerns the AI security server, the service that Anthropic calls for allow or deny verdicts when a Claude Enterprise organization uses Inference hooks.

**"A 500 response gets us a second try."** It doesn't. After the server has responded, Anthropic never retries the exchange. The single retry is reserved for a failed connection attempt; it follows a 100ms delay, fits inside the same timeout budget, and reuses the `webhook-id` and signature.

**"A request from Anthropic's address space must be a hook."** Hooks arrive from `160.79.104.0/21` or `153.61.216.0/21`, and those outbound blocks (not the inbound ranges, which miss some of them) are the ones to allowlist. They also carry unrelated Anthropic egress traffic, so signature verification remains necessary.

**"A quiet Activity Feed means nothing happened."** The circuit breaker stops enforcement after sustained webhook failures, and per-request Inference hooks activities aren't recorded for as long as it is tripped. The only trace of that period in the feed is one `inference_hooks_circuit_breaker_tripped` activity per trip.

**"After a trip, an Owner can only wait."** An Owner may turn **Enforce verdicts** back on whenever they choose. A related assumption is also wrong: Anthropic's automatic recovery checks don't continue regardless, since configuration changes by an Owner stop them.

**"An unfamiliar value in a known field means the frame is invalid."** The protocol adds values over time and defines how to read them. Handle a new `source.client` value or an unrecognized `reason` as `null`. When a `sensitivity_labels` object has a `type` that the server doesn't know, process it as `not_checked`, and when a `content` object does, process it as `not_sent`.